**Letting a support bot look up orders and stock**

A bicycle shop's chat assistant needs live data. The developer currently asks Claude to print a special phrase such as "LOOKUP ORDER", then parses it with a regular expression, one lookup at a time.

Custom tools on Claude Platform replace that trick. You define each tool with a name, a description and an input schema. Claude asks to call the tool, your code runs it, and your code returns the result. The shop could define one tool for order status and another for stock levels, with both running on its own servers.

Parallel tool use helps when a customer asks about an order and a spare part in one message. Claude can call several tools in one response, so it can request both lookups together and the shop's code runs each and returns the results.